# Decision guide: what should a Claude Agent SDK hook return?

A hook callback in the Claude Agent SDK (Python or TypeScript) returns an object with two kinds of fields. Top-level fields are accepted on every event, although some events discard them or deliver them elsewhere. The nested `hookSpecificOutput` object controls the current operation, and its fields depend on the event type. The format is the same JSON output that Claude Code shell command hooks use.

| You want to | Event | Return |
| - | - | - |
| Show the user a message | Any | Top-level `systemMessage` |
| End the current turn | Any | Top-level `continue: false` (`continue_` set to `False` in Python) |
| Decide on a tool call | `PreToolUse` | `permissionDecision` of `"allow"`, `"deny"` or `"ask"`, with `permissionDecisionReason` |
| Postpone a tool call | `PreToolUse` | `permissionDecision: "defer"` |
| Change the tool's input | `PreToolUse` | `updatedInput` |
| Stay out of the decision | `PreToolUse` | `{}` |
| Add information to the result | `PostToolUse` | `additionalContext` |
| Swap the result | `PostToolUse` | `updatedToolOutput` |

Every field in the table other than `systemMessage` and `continue` belongs inside `hookSpecificOutput`.

**Deny or defer?** Pick `"defer"` when the call should be picked up again later. The turn then ends with a result message whose `stop_reason` is `"tool_deferred"`, and the call can be resumed.

**Allow or `{}`?** An empty object is not an approval. It makes no decision, so the normal permission flow applies.

**Append or replace?** `additionalContext` is appended to the tool result. `updatedToolOutput` substitutes the output before Claude sees it, and it works for built-in and MCP tools in both SDKs. The older `updatedMCPToolOutput` field replaces only MCP tool output, so it isn't the choice for a built-in tool.